**Q: My understanding is that changing jurisdictions through `/privacy-legal:customize` reaches beyond the privacy plugin. True?**

True. In anthropics/claude-for-legal, company name, industry, jurisdictions, practice setting and stage form a profile shared across all 12 plugins. The `customize` skill of the privacy-legal plugin tells Claude to write changes to those details to the shared file:

```
~/.claude/plugins/config/claude-for-legal/company-profile.md
```

Claude is also to point out the wider reach of the edit with this note: "This change affects all 12 plugins — any plugin that reads your jurisdiction footprint now sees [new value]." The bracketed part stands for the value you just set.